Each morning, a developer at a recipe-planning startup diffs yesterday's export of access events against today's with a shell script, hoping to spot anything that vanished. She would prefer a real cryptographic check but has no time to write proof code.

Anthropic already publishes one. `axt-verify` is its open-source verifier for the Access Transparency transparency log, and it lives at https://github.com/anthropics/axt-verify. The log is an append-only, signed record of Access Transparency events. It is in beta and is read through the Compliance API by customers eligible for Access Transparency.

She sets `ANTHROPIC_COMPLIANCE_ACCESS_KEY` and runs the tool on a schedule. `--save FILE` writes the checkpoint that a run verified, meaning the signed statement that commits to all entries so far. `--from FILE` on a later run makes the log prove that it still extends that checkpoint. Her exports stay useful too: `axt-verify events FILE` proves those copies are still committed in the log.